Match days bring bursts of traffic to a sports statistics site that converts commentary into JSON through Claude Models on Google Cloud (Google managed). It has only ever used one schema, yet some requests fail with 529 before Claude produces anything.

A JSON output schema is compiled by the API before Claude runs, and that step can return a 429 `rate_limit_error` (code `schema_compilation_rate_limit_exceeded`) or a 529 `overloaded_error`. Certain requests are more prone to these errors even with a single schema:

* those on Claude Models on Google Cloud (Google managed) or Amazon Bedrock
* those from an organization that has HIPAA readiness enabled
* those in a workspace with a customer-managed encryption key

The site falls in the first group, where the compile-time limit also returns 529 in place of 429. It should send requests more slowly, spacing out each burst, and retry failures later.